To give a Subbly customer store credit or take it away, or to update a saved address, pickup contact or payment method, a merchant working with an AI assistant can use Subbly Ecommerce Toolkit from the Claude marketplace. Finding a customer and editing their details, tags, consent and notes sit in the same place. The component that groups this lookup and management of customers, orders and billing is `subbly-customers-and-orders`.